Q: My understanding is that Serval only does help desk tickets, like a smarter inbox for IT. Is that all it covers?

A: It covers more than that. According to Serval's listing on Claude Marketplace, the platform automates employee requests, and also onboarding and offboarding, just-in-time access, "and more." So alongside everyday requests from staff, it takes on the steps that run when someone joins or leaves, along with just-in-time access. Serval describes itself as an AI-native service management platform powered by Claude, aimed at IT and enterprise service teams. This description of scope is Serval's own, since providers on Claude Marketplace are responsible for their product descriptions.